**Q: Starting a Zoom App. Which version of the Zoom Apps SDK should go in my package.json?**

Use `@zoom/appssdk` v0.16.26 or later. That is the version recommended as the latest stable release by the SDK version migration guide in the zoom-apps-sdk skill of the partner-built Zoom plugin for Claude, which lives in the GitHub repository anthropics/knowledge-work-plugins. The guide declares the dependency this way:

```json
{
  "dependencies": {
    "@zoom/appssdk": "^0.16.26"
  }
}
```

The recommendation is written as "v0.16.26+", so 0.16.26 is the floor and later versions also meet it. The Zoom plugin helps plan, build and debug Zoom integrations, and this guide is its set of notes on upgrading `@zoom/appssdk` versions and handling deprecations.